When Gmail authentication fails for the Accounting Email Listener, the Python script from the email-agent demo of the anthropics/claude-agent-sdk-demos repository, two files deserve attention. Start by checking that the OAuth credentials file, `credentials.json`, has been placed where it belongs, in the email-agent directory. Should the problem persist, re-authenticate from scratch after removing the stored token file that was created on the first run, `token.pickle`.